# The process behind a backgrounded Claude Code session

An interactive Claude Code conversation can be moved to the background with `←` or `/background`. It then appears as a row in agent view, the research-preview screen opened with `claude agents`. The conversation and the process that runs it have separate lifetimes: the process can stop while the saved conversation remains available to reopen. Releases v2.1.211 and v2.1.214 changed how these processes end and start again.

## Idle stops

Until v2.1.214, a session backgrounded with `←` or `/background` kept its process, and the background service, running indefinitely. That release began stopping the process once the session sat idle with nothing running, the same treatment any other idle session gets.

## Stops from outside

Claude Code's supervisor can restart session processes. Before v2.1.211 it restarted a `←` or `/background` session whose process had been ended from outside Claude Code. v2.1.211 marked such a session stopped instead. It also honored a stop already recorded on disk, with one exception: a reply you had sent that was still waiting to be delivered.

## Restarts

Two further restart changes shipped in v2.1.211. A session restarted after a crash was told that it had been restarted. A restarted `←` or `/background` session also no longer resumed an interrupted response older than about an hour.

## Reopening

Reopening a stopped session restores its saved conversation from the transcript store, the folders where conversations are saved. v2.1.214 made that restore work even when one of those folders can't be read.